Cost Analysis, a part of the sample Claude Code Productivity Report in Anthropic's `claude-code-monitoring-guide` repository, splits spending by token direction. It lists total input tokens with their dollar cost (3,245,670 tokens, $32.46) and total output tokens with theirs (2,156,780 tokens, $70.99). Two summary lines follow: total cost ($103.45) and cost per issue ($2.46). The amounts are sample data included to show the format.